Running some turns of a Claude Sonnet 5.5 conversation at a different effort level, without losing the prompt cache, is possible on supported platforms. The conversation has to use adaptive thinking for this. If it uses the `between_tools` thinking type, which skips up-front thinking, effort is fixed and an attempt to switch levels fails with a 400 error. The Messages API mechanism for the switch is the per-message `output_config.effort`, which adjusts how many tokens the model spends.